**Teammates keep overwriting the Claude Tag config we deploy. What fits this problem?**

*Every week our Terraform sets Claude's instructions, and every week somebody rewrites them by hand in claude.ai. I'm tired of chasing it. Is there a feature meant for this?*

You've described one of the two situations that Claude Tag read-only mode is meant for: people's manual changes undoing what your pipeline set. The other is simply wanting changes to Claude's settings to go through the pipeline, meaning the scripts or Terraform configuration that call the Claude Tag API (beta, Claude Enterprise organizations only).

Read-only mode is an organization setting. Once an organization owner turns it on, claude.ai and Slack refuse most manual changes, and edits to setting values such as instructions are among the kinds it refuses. Some exceptions remain, so it reduces manual drift without eliminating it.